Kenji tests software for a company that offers virtual property tours. He is writing automated checks for the server that issues video join passes, and he has two open questions: how long a pass should remain good, and what the server should say when a request is malformed.

The required backend assertions in the Zoom plugin's Video SDK Token Contract Test Spec address both. The token TTL, meaning its time to live, must be short-lived and policy-compliant. Invalid input must return a structured 4xx error payload, that is, a client-error status with an organized error body. Kenji can write one test that checks the token's lifetime against policy, using the returned `expiresAt` timestamp, and another that sends invalid input and asserts that a structured 4xx payload comes back.